A museum audio-guide app shows short exhibit notes on a phone screen. The developer gave Claude a template of empty XML tags, but nothing in it says which field should be a brief paragraph and which should be a list.

Placeholder text inside each field of an example template can tell Claude the length and style wanted there. Anthropic's competitor analysis template does this with `<overview>A 50-word summary.</overview>`, `<strengths>- Bullet points</strengths>` and `<strategy>A 30-word strategic response.</strategy>`. Two of these placeholders give a word count, and the other asks for bullets.

The museum developer can fill the empty tags the same way:

```text
<exhibit>
  <summary>A 50-word summary.</summary>
  <highlights>- Bullet points</highlights>
  <next_stop>A 30-word suggestion.</next_stop>
</exhibit>
```

Each instruction then sits in the field it governs, as part of the example output that Claude is asked to follow.